**Why an AGENTS.md import from outside the working directory can be missing**

An `@` import that reaches beyond the working directory needs approval in Claude Code, and only a `CLAUDE.md` import brings up the dialog that asks for it. An `AGENTS.md` with such an import depends on that same approval yet never triggers the dialog. Until the approval has been granted, its external import is omitted, which matches what happens to an unapproved `CLAUDE.md` import. This is a documented limit of agents-md, the mod that loads `AGENTS.md` under `claude-md-or-agents-md` (default) and `claude-md-and-agents-md`.